A team lead named Hana remembers that launching `claude` inside VS Code's built-in terminal used to add Anthropic's editor plugin automatically. A new hire does the same thing today and gets no plugin, so Hana suspects a broken setup.

The Claude Code version explains the difference. Before v2.1.318, starting `claude` in the terminal of VS Code, Cursor, or Devin Desktop installed or updated the Claude Code IDE extension, unless the global config key `autoInstallIdeExtension` was `false`. From v2.1.318 onward, starting `claude` neither installs nor updates the extension.

The new hire can get it by opening an external terminal while the editor is running, starting Claude Code there, and typing `/ide`. That command installs the extension as long as `autoInstallIdeExtension` in `~/.claude.json` is `true`, which is its default.